Claude Opus 4.5 and Claude Opus 4.1 code can contain three things that Claude Opus 5.6 rejects: thinking budgets, sampling parameters (`temperature`, `top_p`, `top_k`) and prefill. Prefill means ending the `messages` list of a Messages API request with a prefilled assistant turn. Among other changes, thinking is always on in Claude Opus 5.6. Its per-token cost is lower than that of both older models, although the same text can take more tokens.